**I'm an Admin on our Claude Enterprise plan and can't find any page for switching on the Compliance API. My colleague, an Owner, found the page but there's no switch. Is something broken?**

Nothing is broken; both of you are seeing what your roles allow. In a Claude Enterprise organization, the Claude Compliance API is turned on or off from Organization settings > API, and only the Primary Owner can do it. Owners see that page but not the Compliance API toggle, which matches your colleague's view. Admins don't see the page at all, which matches yours. Ask your Primary Owner to enable it. If your organization is linked to a parent organization, the person to ask is the parent organization's Primary Owner.